An operations analyst had an agent working through hours of steps, and the conversation kept swelling with messages as well as pictures. She wanted older history condensed automatically once it got too big.

In Anthropic's computer-use-best-practices quickstart, from the claude-quickstarts repository, `cfg.enable_autocompaction` does this. It switches on the API's server-side context-management edit, `compact_20260112`, and it is `true` by default.

The threshold is `cfg.autocompaction_trigger_tokens`. When total input tokens cross that number, the server makes a separate sub-call that condenses the conversation so far into a short summary block. On the next turn, the client drops everything that came before that block.

Two conditions apply. The demo uses it only on supported models (Sonnet/Opus). It is also a first-party-only beta feature, so enabling it with a provider other than `"anthropic"` raises a `ValueError` at startup.